After a semester of civil procedure, a law student drafting a note for a client in a debt collection case types "The responsive pleading was submitted." His client drives a delivery van and has no legal training, so the sentence tells him little.

That very sentence is the counterexample in the `status` skill of the legal-clinic plugin, in Anthropic's anthropics/claude-for-legal repository. In the "What's happened" part of its client letter template, the skill asks for plain English and shows the contrast: write "We filed your answer with the court on [date]" and not "The responsive pleading was submitted." The preferred sentence says who acted, what was filed, where and when. The skill asks for this because it assumes the client is probably stressed and possibly unfamiliar with legal process, and it lists jargon among the things to omit. The student gets this style with `/legal-clinic:status client`.